**The `/effort ultracode` command in Claude Code**

`/effort ultracode` turns on ultracode, the Claude Code setting under which Claude orchestrates dynamic workflows for substantive tasks, for the current session. Adding `off` turns it off:

```text
/effort ultracode
/effort ultracode off
```

The `/effort` slider offers the same choice: press `Tab` to flip the **Ultracode** toggle, then `Enter` to apply it. Both the `off` form and the slider toggle require Claude Code v2.1.284 or later.